**Decision guide: should a Linux user try the Claude Desktop beta?**

Claude Desktop, Anthropic's desktop app for Claude, was announced for Linux on June 30, 2026. Four questions help a Linux user decide whether it fits.

**Do you want Claude somewhere other than a browser tab or the terminal?** The Linux release offers that option. Claude gets an app of its own, and that one app holds chat, Claude Cowork, and Claude Code.

**Are you expecting what the macOS and Windows versions do?** For chat, Claude Cowork, and Claude Code, Anthropic says the Linux app works as those versions do. Computer Use and dictation are the two stated exceptions, so anyone who relies on either should not assume that the Linux beta matches macOS or Windows there.

**Is beta software acceptable for your work?** Anthropic labeled the Linux release a beta when it announced it, and that status belongs in the decision.

**Does installing through apt suit your setup?** Getting started has two parts. You add Anthropic's apt repository, the source of the package, and then you run the install command:

```
sudo apt install claude-desktop
```

From then on, updates to Claude Desktop arrive with the system's ordinary package updates. For a user who already maintains a machine that way, the app stays current through the usual process.